While scripting workspace creation in PHP, a developer at an online tutoring company notices two storage fields. She is about to ask her school-district customer for a second bucket, assuming that each field needs its own.

One bucket covers both. When the Claude Platform Admin API creates a workspace linked to a customer who holds their own bucket under Enterprise Frontier Safeguards (EFS), the bucket registered for that customer goes in `safeguards_storage` and also in `transcripts_storage`. This holds for Amazon S3 and for Google Cloud Storage.

| SDK | First field | Second field |
| --- | --- | --- |
| Java, PHP | `safeguardsStorage` | `transcriptsStorage` |
| C#, Go | `SafeguardsStorage` | `TranscriptsStorage` |

In her PHP code, she passes the district's registered bucket to `safeguardsStorage` and `transcriptsStorage`, using a credential that can attach storage.